The Tripadvisor plugin's listing in the Claude marketplace places a requirement on the model that uses the plugin's hotel tools. It says the model must handle edge cases like ambiguous location names by seeking clarification before executing a search. The example it gives of an ambiguous name is "Springfield".